A freelancer's progress widget sometimes gets `undefined` for a step's identifier or its "working on" text, even though the step itself ran fine. The TypeScript Claude Agent SDK streams each `tool_use` input exactly as the model emitted it. Before execution, Claude Code maps `id` or `task_id` to `taskId` and `active_form` to `activeForm`, yet the stream keeps the original names. The widget should accept every variant:

```typescript
const input = block.input as {
  taskId?: string;
  id?: string;
  task_id?: string;
  activeForm?: string;
  active_form?: string;
};
const taskId = input.taskId ?? input.id ?? input.task_id;
const active = input.activeForm ?? input.active_form;
```

The ID fallback applies to `TaskUpdate` blocks. The label fallback applies to both `TaskCreate` and `TaskUpdate`. With Claude Code v2.1.268 and later, bundled from SDK v0.3.268, these tools are defaults only on Claude Opus 4.7, Claude Sonnet 4.6, Claude Haiku 4.5 and earlier models, and other models must opt in.